**One of my skills comes from an MCP server. I added an allow rule with its name, and the prompt keeps appearing. What am I missing?**

The rule targets the wrong thing. In Claude Code, an `allow` rule in the `Skill(name)` form normally skips the permission prompt for the skill it names, but that doesn't work for a skill supplied by an MCP server. No allow rule written for the skill's name will skip its prompt. Set a permission rule for the MCP server that provides the skill instead. Editing the skill's `allowed-tools` field isn't relevant either, since Claude Code ignores that field in skills from an MCP server.